An upload to the Claude Files API returns a value with an `id` field, and that ID is how a later message points at the document. In the Anthropic Rust SDK, the code borrows the ID from the upload result, wraps it in a document block, and calls `.into()` so the block fits among the message's other content blocks. The function that does the wrapping is `DocumentBlockParam::from_file_id`.

```rust
let file = client.files().upload(upload).await?;
let question = MessageParam::user([
    DocumentBlockParam::from_file_id(&file.id).into(),
    ContentBlockParam::text("What does this PDF conclude?"),
]);
```